# Troubleshooting: a 400 error on Managed Agents memory store requests

**Applies to:** Claude Managed Agents (beta), using the Anthropic SDKs or raw HTTP.

**Symptom.** Agent and session calls succeed, but requests to memory store endpoints come back with a 400 error.

**What to check.** Look at which beta headers the failing request carries. A beta header is the label in the `anthropic-beta` HTTP header that enables a beta feature. If a memory store request carries both `managed-agents-2026-04-01` and `agent-memory-2026-07-22`, the API returns a 400.

**How it happens.** Memory Stores have their own header, `agent-memory-2026-07-22`, which replaces the general Managed Agents header on memory store endpoints. The SDK already sets it on every `client.beta.memory_stores.*` call. If your code, perhaps a shared helper, also adds `managed-agents-2026-04-01` to each Managed Agents call, the memory store request ends up with both.

**Fix.** With the SDK, remove `managed-agents-2026-04-01` from memory store calls and let the automatic header stand alone. Over raw HTTP, send only the memory header to these endpoints:

```
anthropic-beta: agent-memory-2026-07-22
```

**Avoid overcorrecting.** Not every request that involves memory is a memory store request. Attaching a memory store to a session (one run of an agent) is a session call, and it continues to use `managed-agents-2026-04-01`. When you edit header logic, sort requests by the endpoint they hit: memory store endpoints take `agent-memory-2026-07-22`, and session endpoints keep `managed-agents-2026-04-01` even when a memory store is being attached.